Someone who submits work to anthropics/k12-teacher-skills on an employer's behalf has to consider whether the employer may hold rights in that work. If it may, the repository's CONTRIBUTING.md says the employer should sign an agreement of its own, and the address to contact to set this up is opensource-cla@anthropic.com. That employer-level Contributor License Agreement (CLA) is called the Corporate CLA. The repository contains the agent skills included with Claude for Teachers.